**Decision guide: which client construction fits your credentials in the Anthropic Java SDK?**

Every call to the Claude API from Java goes through an `AnthropicClient`, which `AnthropicOkHttpClient` builds. There are three construction forms, and the choice depends on where the credential lives and what it covers. All three use these imports:

```java
import com.anthropic.client.AnthropicClient;
import com.anthropic.client.okhttp.AnthropicOkHttpClient;
```

*The credential is already in your environment.* Use the default. It picks up `ANTHROPIC_API_KEY`, or `ANTHROPIC_AUTH_TOKEN`, or a profile from `ant auth login`. For local development this is the preferred form, and it is better than writing a key into the code.

```java
AnthropicClient client = AnthropicOkHttpClient.fromEnv();
```

*A particular key has to be injected.* The builder has an `apiKey` method for this. Reserve it for cases where you must supply a specific key yourself.

```java
AnthropicClient client = AnthropicOkHttpClient.builder()
    .apiKey("your-api-key")
    .build();
```

*Your key is not scoped to one workspace.* Name the workspace in the `anthropic-workspace-id` header. The builder has its own `fromEnv()` step, so credentials still come from the environment while `putHeader` adds the workspace id.

```java
AnthropicClient client = AnthropicOkHttpClient.builder()
    .fromEnv()
    .putHeader("anthropic-workspace-id", "wrkspc_...")
    .build();
```

Note the difference between the first and third forms. The static `AnthropicOkHttpClient.fromEnv()` hands back a finished client, whereas `builder().fromEnv()` continues the chain, which ends in `.build()` after the header is set. Replace `wrkspc_...` with the id of the workspace you want.